`annotations` support in the `tool()` helper function was added to the Claude Agent SDK for TypeScript in version 0.2.27. Annotations are optional, and they specify MCP (Model Context Protocol) tool hints for the tool being defined. The release named four hints:

```
readOnlyHint
destructiveHint
openWorldHint
idempotentHint
```